**`role="img"` and `aria-labelledby` in `k12-check-for-understanding`**

`role="img"` and `aria-labelledby` are the attributes that Anthropic's `k12-check-for-understanding` skill (anthropics/k12-teacher-skills) puts on SVG figures so that a screen reader announces both the `<title>` and the `<desc>`:

```html
<svg viewBox="0 0 420 110" role="img" aria-labelledby="i1-t i1-d"
     xmlns="http://www.w3.org/2000/svg">
  <title id="i1-t">[what the figure shows, in the terms the item is read in]</title>
  <desc id="i1-d">[enough detail to work the item from this text alone]</desc>
</svg>
```

Identical markup goes in the student file and the teacher file. Where the answer depends on a property that only the figure carries, the stem (the item's prompt) names that property too.